**Structured outputs for Claude image coordinates**

Structured outputs is the Claude API feature in which the developer defines a schema for Claude's response. Applied to image location tasks, it makes Claude deliver coordinates as machine-readable JSON and not as prose. One suitable schema describes an object holding an `[x1, y1, x2, y2]` array for every element Claude detects, where the first pair of numbers is the top-left corner of the bounding box and the second pair is the bottom-right corner.